**If a URL came from a page on a site I trust, can my policy trust it too?**

Treat it as hostile. Hostnames and URLs drawn from page content can be chosen by an attacker, and a production URL policy for the SDK browser toolset (beta, Python and TypeScript) has to account for that. Getting the policy production ready is your job, since you write it.

Some traffic never reaches the policy. Clicked links, submitted forms, redirects and requests a page sends by itself are visible only to your driver, the class that operates the browser, so check them there with request interception. Container egress rules then handle whatever no URL check can see. Browser-accurate parsing and refusing unintended schemes belong on the list as well.